**What the file behind `claude_survey_responses_exported` contains**

In the Claude Compliance API activity feed (`GET /v1/compliance/activities`), `claude_survey_responses_exported` marks an organization admin's download of an in-app survey's responses as a CSV file. That file has one row per response. Each row holds the member's email address, the groups, department and cost center they were invited through, the product they answered in, the submission time, and their answers. The email address is blank when it is no longer available, for example because the member left the organization.